**`ssh.log` confirms that `sshHostProgramsPreinstalled` is on**

`ssh.log`, in the logs directory of a device running Claude Desktop, shows whether `sshHostProgramsPreinstalled` took effect. Have the user quit and reopen Claude Desktop and connect to an SSH host, then look for this text:

```
two programs preinstalled on SSH hosts
```

Repeat the check on each device, not only the pilot. If Claude Desktop can't read a device's policy, it can upload the remote server and Claude Code to home directories, just as it does without the key.